**Q: What's the "crossroads" in Anthropic's Code Modernization Playbook?**

Anthropic's Code Modernization Playbook opens by saying that IT and engineering organizations are at a crossroads, and it lays out the dilemma as three pairs of choices. An organization can maintain its legacy systems or upgrade them. It can "keep the lights on" or spend precious engineering resources migrating its codebase to Python or Java. And it can stick with a battle-tested monolith or take on the complex work of decomposing it into microservices. Each pair sets staying with the current system against investing in change.